`/claude-api build-eval` supplies a missing piece for latency work on a Claude API application: it builds an eval, a check on answer quality, for a project without one. The check matters because every latency change carries some risk. A change to the agent loop, for instance, can move seconds in either direction, adding them as well as removing them. A change counts as a win only when the eval shows that quality held and a measurement shows that the wait fell.